Since Kenji packaged his team's configuration as a Claude Code plugin, his linter runs two times whenever Claude edits a file. He has reread `hooks/hooks.json` and found just one entry.

The second copy is in his settings file. When he migrated, he copied the `hooks` object from `.claude/settings.json` into the plugin and left the original in place. Plugin skills and agents get the plugin name as a prefix, such as `/my-plugin:deploy`, but hooks have no prefix. A hook that is in both the settings file and the plugin's `hooks/hooks.json` therefore runs twice each time its event fires.

Kenji ends the double run by deleting the `hooks` object from his settings file, after the plugin loads without the `--plugin-dir` flag. He skips that cleanup if he also works where a repository plugin doesn't load, such as a `claude -p` run in a CI checkout that was never trusted.